**Is the string from `get_complete_response` always complete?**

*The name suggests so. Here's the Python helper we use with the Claude Messages API:*

```python
def get_complete_response(client, prompt, max_attempts=3):
    messages = [{"role": "user", "content": prompt}]
    full_response = ""

    for _ in range(max_attempts):
        response = client.messages.create(
            model="claude-opus-5-6", messages=messages, max_tokens=4096
        )
        full_response += next(
            (block.text for block in response.content if block.type == "text"), ""
        )
        if response.stop_reason != "max_tokens":
            break
        messages = [
            {"role": "user", "content": prompt},
            {"role": "assistant", "content": full_response},
            {"role": "user", "content": "Please continue from where you left off."},
        ]

    return full_response
```

No. It continues only on `max_tokens`. Every other `stop_reason` breaks the loop, including `model_context_window_exceeded` and `refusal`, and the text concatenated so far is returned. The same happens when `max_attempts` runs out while the answer is still truncated. With Resumable Messages (beta) enabled on the request, it can also lose text, because `content` omits the incomplete block.